Where the typed result turns up after a Claude structured outputs request depends on the SDK language. Two SDKs hang it on the response: TypeScript as `response.parsed_output`, and PHP as `$message->parsedOutput()`, where an unsuccessful parse produces `null` or an error array. Two reach it through content blocks: C# with `block.Parsed()`, and Java with a text block's `.text()`. Go's beta struct support fills your own variable, the one whose pointer went into `Schema`.